**Q: I was planning a switch statement over every Managed Agents error type that throws on anything it doesn't know. Good idea?**

Throwing isn't necessary. In a `session.error` event from Managed Agents (beta, Claude API), clients that don't recognize a new error code can match on `retry_status` and `message` alone. Your default branch can log the human-readable `message` and then act on the `type` of `retry_status`: `retrying`, `exhausted` or `terminal`.

There is also a dedicated fallback variant, `unknown_error`, reported when an unknown or unexpected error occurs during session execution. It has `type: "unknown_error"`, a `message` and a `retry_status`, so the same default branch can handle both it and any error code that your client hasn't seen.